**Claude 101 on Claude Academy**

Claude 101 is a course on Claude Academy, and its subject is using Claude for everyday work. It opens with what Claude is, how to have an effective first conversation with it, and the basics of effective prompting. From there it moves to projects, artifacts, and skills, and then to connected tools. The course is presented as the starting point for anyone who is bringing Claude into their daily work.